**Fetching a generated file without an SDK**

*Plain HTTP client here. Claude's code execution made a file and I have its ID. What's the route?*

Request the file's content from the Files API, putting your ID in place of `{file_id}`:

```text
GET /v1/files/{file_id}/content
```

Two equivalents may be handy. From a terminal, the CLI command is `ant files download`, and in the PHP SDK the method is `$client->files->download()`.

You don't have to fetch it immediately. A file that the code execution tool created in the Files API persists until you delete it. The limit of up to 30 days concerns data held in the sandbox container where the code ran, and Files API files aren't subject to it.